Managed Agents appears in the tool runner's supported APIs on just two platforms, the Claude API and Claude Platform on AWS. There the support is in beta and applies to all models. The tool runner is the SDK helper that executes a developer's tools when Claude calls them; for Managed Agents, the Python, TypeScript and Go SDKs supply a session tool runner for a session's custom tool calls. Amazon Bedrock, Amazon Bedrock (bedrock-runtime), both Google Cloud offerings and Microsoft Foundry list the Messages API alone.